**Q: I'm a product owner and I've never written a spec prompt. What should I actually tell Claude to turn our idea document into something engineering can use?**

Anthropic's "The AI-native SDLC playbook" (Louis Claxton, August 21, 2026) gives a sample prompt for its Design stage. You attach intent.md, the markdown proto-spec recording what is wanted, why and under which constraints, in a session where your organization's skills (policies written down for Claude to apply) are available. The prompt reads:

```
Read the attached intent.md and produce a requirements and design spec for integrating it into our existing codebase. Apply the skills available to you so the plan conforms to our brand guidelines, security policies and UX standards. Document the spec fully as spec.md, ready to hand to the engineering team. Describe clearly any areas of concern, especially where you cannot satisfy contradicting policies.
```

The deliverable is spec.md, with policy conflicts described openly.